**Web Search missing from the Claude and Code tabs behind the Claude apps gateway**

Web Search can be off in the Claude and Code tabs of Claude Desktop on third-party (3P) even though the Claude apps gateway sends requests to a provider that supports it. The Anthropic API, Microsoft Foundry, and Google Cloud's Agent Platform all allow Web Search as upstreams of that gateway. When it is turned off in those two tabs anyway, check the gateway policy: one that holds settings under the `code` key has this effect.